**Does the status code tell me whether I forgot the beta header or sent the wrong sort of API key to organization webhooks?**

It doesn't. Organization webhooks, a beta feature of the Claude API managed under `/v1/organizations/webhooks`, return `404` for both mistakes: a request without `anthropic-beta: webhooks-2026-10-07`, and a request made with a kind of credential these requests don't accept. Rule them out one at a time. Confirm that the header is present on raw HTTP requests, since the SDK and the CLI add it for you. Then confirm that the credential is an Admin API key, an access token with the `org:admin` scope, or a personal or service account key scoped to the organization. If both check out, a `404` has other possible causes, such as the feature not being turned on for your organization.